At a regional clinic-supplies wholesaler, a backend developer finds that the inventory server used by an AI agent crashes whenever the warehouse system is slow. The same request code is pasted into six tools, and two similar lookups return differently shaped results.

All three problems appear on the code quality checklist of the Node/TypeScript guide in the mcp-builder skill, published in Anthropic's anthropics/skills repository for MCP (Model Context Protocol) servers already on v1 of `@modelcontextprotocol/sdk`. All network operations should handle timeouts and connection errors gracefully. Common functionality should be extracted into reusable functions. Return types should be consistent across similar operations. The guide's best practices describe how to do the extraction: build shared API clients for HTTP requests, centralize error handling in utility functions, and never copy-paste similar code between tools. Logic written twice should become a function.